**Recording developer IPs behind an ALB with Claude apps gateway**

Behind a load balancer, audit events and per-IP sign-in rate limits should see the developer's address and not the balancer's. Nodes of an internal Application Load Balancer take their addresses from the subnets it is attached to, so Anthropic's example AWS deployment of Claude apps gateway (ECS or EKS; an example, not a supported production setup) trusts those subnets' CIDRs. The cost is that any machine in them could forge `X-Forwarded-For`, so don't share them with untrusted workloads or let the corporate CIDR overlap them. The setting is `trusted_proxies`, under `listen` in `gateway.yaml`.

```yaml
trusted_proxies: [<your-alb-subnet-cidrs>]
```